"Edit the headline text in my Canva design" and "Give me feedback on this design's visual hierarchy" are ordinary sentences that work as requests to Claude. So are "Check this Canva design against my brand kit" and, for users on the Canva Enterprise plan that bulk creation requires, "Bulk create designs from this spreadsheet using my brand template". All four appear as example prompts in the marketplace listing for the Canva plugin, which tells users to describe what they want in plain language after installing it.